**Cleaning up after Move to project: what gets deleted along with what?**

**Move to project** leaves two things behind: a thread in your Claude Code project, started from a copy, and the archived original claude.ai chat or cloud session.

Deleting the project, or choosing **Delete** in the thread's menu, usually deletes the archived original as well. It isn't guaranteed, so if the original is still in your archive afterward, delete it there. The other direction doesn't cascade: when you delete only the archived original, the thread and its files stay in the project. Projects are in public beta, and **Move to project** is available on Pro, Max, Ultra, and Team plans, not Enterprise.